Two coauthors disagree about a write-up of a conjecture that their run did not settle. One thinks that the proved special cases belong in an appendix, and she asks why they fill the main text.

The `siege` skill of the math-proof Claude Code plugin gives its reason in the instructions for drafting `proof.md`. For a goal the attempt did not settle, "a referee judges it by the reductions and partial results it actually establishes, so these are the document, not side notes." The instruction applies in the FULL tail of post-round steps, when the run reached ESC_ROUND (the round where escalation can begin) and the newest [GOAL] line in the claims ledger is not certified. The judge sub-agent then writes those proved results in the body, with their proofs, ahead of the statement of what remains open.